**Q: How do I see how much each member has spent against their cap on the Claude Platform?**

Call List Effective Spend Limits in the Claude Platform Organization API:

```
GET /v1/organizations/spend_limits/effective
```

For each member of the organization, it lists two things: the member's effective spend limit and the member's period-to-date spend, that is, the amount spent so far in the period. Because the limit and the spend come from the same endpoint, one listing is enough to compare them member by member. The path ends in `/effective` and takes no user ID.